Ten minutes after releasing his weather lookup server, Tomasz notices a typo in its description. His instinct is to fix the text and push the listing again under the same number, `1.0.0`. The MCP Registry, the preview-stage registry for Model Context Protocol (MCP) servers, does not work that way. Each publication MUST carry a unique version string in `server.json`, so `1.0.0` cannot be used a second time. The entry that is already out is also frozen: after publication, neither the version string nor the other metadata can be changed. To get the corrected description listed, Tomasz edits `server.json`, sets the top-level `version` to a string he has never published for this server, and publishes that as a new version.